Getting scheduling, routing, and report compilation to happen on schedule without the founder is the end point of a two-step exercise. Claude first designs four components: a sprint cadence, a minimum template for specs, a decision tree for bug triage, and a weekly metrics brief drawn from the company's actual data sources. Together they form a lightweight product management operating system, whose recurring elements Claude Cowork is then set up to implement and run. This is the product management exercise from the Launch stage chapter of Anthropic's Founder's Playbook.